**Q: In my Managed Agents webhook handler, should I wrap `sessions.retrieve` in a catch-all and ignore whatever it throws?**

Catch only 404 and 403. The setup guide for the Linear × Claude Managed Agents quickstart explains why those two are expected: an Anthropic webhook fires for every session in the workspace, and sessions created under other API keys in that workspace aren't readable by yours. A 404 or 403 on `sessions.retrieve` is therefore something the handler can absorb.

A 429 or a 5xx is different. The guide treats those as real failures that should be retried, so a catch-all that swallows them is the wrong design.